`try` goes outside the `with client.messages.stream(...)` statement when Python code handles Claude API stream errors, so that it covers both the block and its `text_stream` loop. Three handlers from the Python SDK follow: `anthropic.APIConnectionError` first, `anthropic.RateLimitError` second, and `anthropic.APIStatusError` last. In the example, `client` is the SDK client.

```python
try:
    with client.messages.stream(
        model="claude-opus-5-6",
        max_tokens=64000,
        messages=[{"role": "user", "content": "Write a story"}]
    ) as stream:
        for text in stream.text_stream:
            print(text, end="", flush=True)
except anthropic.APIConnectionError:
    print("\nConnection lost. Please retry.")
except anthropic.RateLimitError:
    print("\nRate limited. Please wait and retry.")
except anthropic.APIStatusError as e:
    print(f"\nAPI error: {e.status_code}")
```